Each time Hana asks Claude Code to read a documentation page, her network monitor shows a call to `api.anthropic.com` just before the page loads. Her team's desktop app is configured with Google Cloud's Agent Platform, so the extra call puzzles her.

She is seeing the Web Fetch domain check, which runs in Code sessions of Claude Desktop on third-party (3P). Before Claude Code fetches a page, it sends that page's hostname to `api.anthropic.com`. The check is on by default.

Her administrator can turn it off in managed configuration in either of two ways. One is to set `skipWebFetchPreflight` to `true`, which skips the check. The other is to add `WebFetch` to `disabledBuiltinTools`, which disables the built-in tool itself. Since Hana relies on Claude Code to read web pages, `skipWebFetchPreflight` is the option that matches her work.